# Timeline: One Morning with the Claude for Manufacturing Production Report

This timeline follows Chain 3, the only scheduled chain in the Claude for Manufacturing plugin. The clock times are the illustrative ones that appear in the plugin's scheduling document.

**The night before.** The plant's export is due to land. The morning run does not depend on its arrival in order to finish.

**Overnight, around 4am.** If the plant has arranged a trigger on its own side, Chain 3 rewrites the morning production report. The purpose is to have the report in existence before anyone asks for it.

**During the run.** Should the export be missing, the run completes and puts that gap at the top of the report. The document's rule is that "A missing export is a finding, not an exception."

**When the run reports back.** A skill may say "Updated the Operations Command Center" only if the publish call returned a URL in that same run, as `live-dashboard.md` requires. That sentence describes a call that ran. The skill may not add "the dashboard will update every morning", because nothing in the plugin makes that happen.

**6am.** The supervisor looks for the numbers. Silence, stale data and a crashed run would all read the same way at this point, as nothing to look at, which is the reason the run reports gaps instead of failing on them.

**6:15am.** At a plant where a person is the trigger, the supervisor says "morning report" and receives the same artifact. The document calls a person a legitimate trigger and says most plants will start this way, spending two minutes in place of the ninety that hand assembly typically takes.